**Q: Do tool definitions need their own cache marker, or can one cover them along with my instructions? (Claude API)**

One marker covers both. For prompt caching, a Claude API request renders in a fixed order: `tools` -> `system` -> `messages`. A `cache_control` breakpoint caches the rendered prefix up to its position, so a breakpoint on the last system block includes the tools that rendered before it, plus the system prompt itself.

```json
"system": [
  {"type": "text", "text": "<your instructions>", "cache_control": {"type": "ephemeral"}}
]
```

The same ordering has a cost to keep in mind. Caching matches exact bytes from the start of the prompt, so a different tool in the list invalidates that system breakpoint even when the system text is unchanged.